**Too many peaks in a PeakVI run**

Subsetting to the top 50k peaks is the suggested fix when PeakVI, a deep generative model for scATAC-seq data, trains slowly, since the listed cause is too many peaks. If a memory error occurs, the listed cause is a large peak matrix, and the remedy has two parts: switch to sparse format and cut the peak count. Both diagnoses come from the troubleshooting table in the PeakVI reference of the scvi-tools skill in Anthropic's bio-research plugin.